**Latest figures or a past period: say which one Claude should use**

One financial question calls for the most recent numbers that can be retrieved, and another depends on a particular stretch of history. Decide which case applies to your analysis and write it into the prompt for Claude, either by asking for the latest available data or by identifying the historical data you want. The consideration behind this choice is called data freshness.